An `invalid_scope` result for the scope `roles` is the required outcome in one check of a Keycloak realm that accepts workload authorization grants, which a self-hosted Claude Managed Agents deployment signs. During realm setup, the administrator removes `roles` from the client scopes of the deployment's Keycloak client. The check that adds `roles` and must see `invalid_scope` is the operator's scope test, run before the realm is used.